A database administrator at a museum gets a request from the ticketing team. They want to ask questions about visitor numbers in ordinary language through an AI tool. His first concern is practical: he needs to know what kind of commands the tool would send to the tables he maintains.

The Claude marketplace listing for the Analytics Agent plugin answers this in one sentence: "It only sends SELECT statements." In SQL, the language used to query databases, SELECT is the statement that retrieves data. By the listing's account, when someone on the ticketing team asks for last month's attendance, whatever Analytics Agent sends to the database is a SELECT statement. The administrator should take this as the listing's own claim about the plugin, which answers plain-English questions about data with a number and its calculation.